**Usage example for the Zoom plugin's `ZoomWebSocketClient`**

The usage example in the WebSocket connection reference of the partner-built Zoom plugin (anthropics/knowledge-work-plugins) registers handlers for three Zoom events on a `ZoomWebSocketClient` instance named `client`. Each handler logs one field of the event payload. After all three are in place, the example opens the connection with `client.connect()`.

```javascript
client.on('meeting.started', (payload) => {
  console.log(`Meeting started: ${payload.object.topic}`);
});

client.on('meeting.ended', (payload) => {
  console.log(`Meeting ended: ${payload.object.uuid}`);
});

client.on('meeting.participant_joined', (payload) => {
  console.log(`Participant joined: ${payload.object.participant.user_name}`);
});

client.connect();
```